`CLAUDE_CODE_ENABLE_AUTO_MODE` was the opt-in that Claude Code users on Amazon Bedrock, Vertex AI and Foundry needed before they could use auto mode, one of Claude Code's permission modes. Claude Code 2.1.207 removed that requirement on all three providers, so auto mode became available there without the variable. The same release names `disableAutoMode` in settings as the way to switch auto mode off.